Two colleagues at a science podcast disagree about whether their Bluesky announcements work better as single posts or as short threads. The producer suggests a modest test, provided that the comparison is fair and that there are clear rules for deciding what the result means.

Designing such a test is the purpose of `bluesky-editorial-experiment`, a skill that Automations.app includes in its Bluesky Posts Skills plugin for Claude. It designs a small, human-reviewed Bluesky content experiment with three components: a defensible comparison, decision rules and integrity checks. For the podcast team, the comparison would set single posts against threads, and the decision rules would state how to act on the outcome. The skill's output is the design of the experiment. People review it, and because the plugin has no live integration or posting, the team publishes the test posts themselves.